Before Claude starts calling his warehouse inventory service from Slack, Tomás wants a realistic test fixture of what each call will carry.

With Federated agent access, Claude Tag sends his gateway a signed JWT in the `Authorization: Bearer` header. For a gateway registered as `https://gateway.example.com` and a request from a single Slack channel, the decoded payload looks like this (made-up IDs):

```json
{
  "iss": "https://identity.anthropic.com/agents",
  "sub": "wimse://identity.anthropic.com/org/org_01Hx7rQkPzT9sN3mVbJw2eYd/agent/cagt_01Mz4kVnXr8TqWb2pLsJ7hYe",
  "aud": ["https://gateway.example.com"],
  "iat": 1756600000,
  "nbf": 1756599985,
  "exp": 1756600600,
  "jti": "MX4KT2R7WBH5QZ3NDJ6PVA25FC",
  "tenant": "org_01Hx7rQkPzT9sN3mVbJw2eYd",
  "agent_id": "cagt_01Mz4kVnXr8TqWb2pLsJ7hYe",
  "profile_id": "capp_01Qw9tHnKj5Rz3mXb7PvL2cY",
  "platform": "slack",
  "slack_workspace_id": "T01HX7RQKPZT",
  "slack_channel_id": "C01MZ4KVNXRT"
}
```

The `aud` claim is a one-element array, and `profile_id` starts with `capp_`. Real tokens may carry extra opaque claims, which his code must ignore and never use for authorization. The Slack claims can be missing, for example for a channel shared with another workspace in an Enterprise Grid. A rule that needs them should refuse a token that lacks them.